The Modify Your Claude Code Desktop by MakeBox plugin, listed in the Claude marketplace, includes two items: `personalize` and `register.tsx`. The first of these, `personalize`, walks a person through the plugin one step at a time. It begins with connecting their computer and continues to choosing a ready design and building their own theme, moving background and buttons.